**Q: Steps in Skill 8, Integration and Synthesis?**

The workflow for Skill 8 in the Bio-Research plugin's scientific-problem-selection skill runs in four phases. Phase 1 gathers the outputs, meaning the completed documents, from the earlier skills. In Phase 2 the researcher creates a narrative arc, a story structure for the project. Phase 3 covers communication formats, which are a short presentation, a written summary and an elevator pitch. The last step, Phase 4, is writing an integration document, a complete project plan that brings all the skills together.